**Five assumptions to correct about Claude Managed Agents cloud sandboxes**

Cloud sandboxes are the pre-stocked Linux containers used by `cloud` environments in Claude Managed Agents, a beta product. Developers often arrive with expectations that need adjusting.

**"An installed database is a running database."** PostgreSQL 16 and Redis 7 ship with their servers and their clients, `psql` and `redis-cli`, but both servers are off by default. SQLite is reached through language bindings, for instance the `sqlite3` module in Python.

**"A different Playwright release is a harmless swap."** Installing another version of the Playwright browser automation library makes it search for a browser build that is absent. Stay with the pre-installed packages. Chromium is the browser provided, while Firefox and WebKit are not installed.

**"The `ruby` command will match my project."** It runs Ruby 3.3, the default. Ruby 3.1 and 3.2 are also installed, and the agent reaches one by sourcing that version's `use-ruby-*` script from `PATH`, which switches the current shell. Bundler and RubyGems manage packages.

**"OCR is ready for any language."** The `tesseract` optical character recognition tool is installed with English language data. It belongs to a wider document and media kit: `ffmpeg`, ImageMagick (`convert`, `identify`), `pandoc`, LibreOffice in headless form, Poppler's `pdftotext` and `pdftoppm`, `qpdf`, and TeX Live with `pdflatex`, `xelatex` and `latexmk`.

**"An isolated container means nothing is kept."** Managed Agents sessions hold state, and a transcript remains until you delete it. The product is not eligible for zero data retention (ZDR), apart from self-hosted Managed Agents under Legacy ZDR.